**How Claude Code's user and project local files get created**

`~/.claude/settings.json` (user settings, for you in every project on the machine) and `.claude/settings.local.json` (project local settings, for you in one project) can be created by you or by Claude Code. Claude Code writes the user file when you save a user setting, such as the theme. It writes the project local file when you give a standing approval on a permission prompt, for instance by choosing "Yes, and don't ask again" for a Bash command.